Factory's CTO and Co-Founder, Eno Reyes, said in Anthropic's case study that the company is "trying to model human cognition" with its Droids, AI systems that automate software development. He listed what such agentic systems must have: planning, subgoal decomposition, reflection on failure, refinement of tasks as they act, short-term and long-term memory, information retrieval and tool use. Factory was using the Claude 3 model family, and Reyes said, "Anthropic and Claude have consistently delivered what we need to get there."